The `morning-plant-pulse` skill in the Claude for Manufacturing plugin attaches conditions to several of its reference files. It tells Claude to load `reference/compute-engine.md` before building the page, since that file describes what `pulse_model.json` holds and how each part is labelled. It says to read `shared/scheduling.md` before claiming anything about the trigger that starts the run. And it points to `shared/approval-gates.md` for cases where a match rests on a normalization nobody has approved.